**How to fetch daily activity summaries with curl**

These steps call Get Activity Summaries in the Claude API. The organization must be on a Claude Enterprise plan, and the API key needs the `read:analytics` scope.

1. Send the request. The `-G` flag makes curl pass `starting_date` as a query parameter on a GET request.

```bash
curl -G https://api.anthropic.com/v1/organizations/analytics/summaries \
    -H 'anthropic-version: 2026-10-21' \
    -H "Authorization: Bearer $ANTHROPIC_API_KEY" \
    -d 'starting_date=2026-09-01'
```

2. Read the 200 response. It is a JSON object with two members: `data`, an array of per-day summary objects, and `next_page`. Every summary carries `starting_at`, `ending_at`, seat and invite counts, daily, weekly and monthly active-user counts, and adoption rates. Per-product counts follow for Cowork, Chat and Cowork unified, chat, Claude Code, Claude Design, Claude Tag, Claude in Office and Claude Science. Of these, only the Cowork counts are always present; the others are optional and may be omitted.

3. Find a product by its prefix, which does not always match the product name. Claude in Office appears under `office_agent_`. Use `office_agent_daily_active_user_count` for the requested day, `office_agent_weekly_active_user_count` for the 7-day rolling window, and `office_agent_monthly_active_user_count` for the 30-day rolling window. While the per-product breakdown is not enabled for the organization, these three fields are absent.

4. Stop after one request. `next_page` is a string or null: an opaque cursor for the following page, or null when no results remain. The day series currently arrives in full, so the value is always null and there is no cursor to send back.

Data is typically available with a 1-day lag and may be revised by a few percent over the following days.